When a developer wants Claude to pick a tool at the right moment and use it properly, the place to give that guidance is the tool definition itself. In Claude API tool use, where an application offers functions that Claude can call, Claude leans heavily on written explanations to understand both the timing and the manner of a call. A trigger condition such as "Call this when the user asks about current prices or recent events" is the kind of detail to include. That text belongs in the tool's `description`, which should be written in detail.